**Q: I'm new to administering Claude Tag and can't find "Federated agent access" anywhere in the left navigation. Where did it go?**

There are two possible reasons. The item is hidden from channel managers and from admins whose Claude Tag permission covers specific channels only, because connecting a system needs full Claude Tag management permission. Separately, Federated agent access isn't available to organizations whose compliance configuration excludes it. To tell which applies, ask an organization Owner, or an admin with full Claude Tag management permission, to look under **Claude Tag** in the admin settings and open the page. If it's missing for them too, your organization's compliance configuration excludes the feature. Follow the same steps for a dialog message containing "isn't enabled for your organization yet".